Claude Tag had its channel rule limit raised, according to the Claude Code 2.1.293 changelog entry. In Claude Tag admin settings, the limit went from 20 to 50, and it applies for each workspace and for the organization-wide Slack page. That entry also changed Claude in Slack so that it joins announcement channels, where only admins can post, without posting its intro.